`claude update` is the first fix for a turn that stops with `Socket is closed`, an error meaning a streaming connection closed mid-response. Claude Code releases before v2.1.214 didn't retry this failure, so the turn ended with the error. Update to v2.1.214 or later and send your message again:

```bash
claude update
```

If turns still fail behind the same proxy afterward, go through the checks for `Unable to connect to API` and review your proxy setup.